The In Scope list in a Model Context Protocol (MCP) Working Group charter enumerates the group's responsibilities. A Working Group (WG) produces concrete deliverables such as SEPs, implementations and code, and the SEP-2149 charter template (created 2025-01-15, Final status) names four things its list includes. Specification Work covers the specific spec sections or SEPs the WG owns. Reference Implementations covers SDK components or reference implementations. Cross-Cutting Concerns are areas that require coordination with other groups. Documentation covers the WG's documentation responsibilities.